Tab 3 of the datapack-builder skill's workbook, the Balance Sheet, shows financial position at period end. The skill, from Anthropic's Investment Banking plugin, lists five groups:

- Current assets: cash, AR (accounts receivable), inventory, prepaid, other
- Long-term assets: PP&E (property, plant and equipment), intangibles, goodwill, other
- Current liabilities: AP (accounts payable), accrued expenses, current portion of debt, other
- Long-term liabilities: long-term debt, deferred taxes, other
- Shareholders' equity: common stock, retained earnings, other

The tab verifies that Assets = Liabilities + Equity and includes a working capital calculation.